A client service associate often finds that follow-ups mentioned during meeting prep get lost afterwards, and he wants them gathered in one list before the clients arrive. The fictional Miller sample of `/pre-meeting` output in Anthropic's Claude for Financial Advisors plugin ends with such a list, the Action Items Draft, written as an unchecked checklist:

```
- [ ] Rebalance decision — confirm in meeting
- [ ] Model partial Roth conversion; send summary
- [ ] Deliver 529 comparison
- [ ] Close umbrella policy review with quote decision
```

Each item comes from earlier in the prep doc. The rebalance and the Roth conversion are planning topics, the umbrella quote is an open item, and the 529 comparison for the new grandchild appears as both. Nothing is ticked off, and the rebalance is left to be confirmed in the meeting. The Miller household is invented.